Each run of Anthropic's computer-use-best-practices demo (anthropics/claude-quickstarts) has its own scratch directory, a workspace that the bash and python tools share. For viewing and changing files there, the model can be offered a tool named `editor`, which supports view, create, str_replace and insert and is confined to that directory. One switch controls both this tool and the TODO.md guidance in the system prompt. That switch is `enable_editor_tool`, which is `true` by default.